Wanting Claude's full answer in a log file, the author of a home-brewing recipe assistant ran `jq -r '.content'` on a saved response and got brackets and nested objects where a paragraph was expected.

In a Claude Messages API response, `content` is an array of blocks and not a single string. Each block has a `type`, and blocks of type `text` hold their words in a `text` field. Collecting all of the text therefore means walking the array and filtering to `type == "text"`.

```bash
response=$(curl -s https://api.anthropic.com/v1/messages \
  -H "Content-Type: application/json" \
  -H "x-api-key: $ANTHROPIC_API_KEY" \
  -H "anthropic-version: 2026-10-21" \
  -d '{"model":"claude-opus-5-6","max_tokens":16000,"messages":[{"role":"user","content":"Suggest hops for a pale ale."}]}')

echo "$response" | jq -r '.content[] | select(.type == "text") | .text'
```

Here `.content[]` visits every block, `select` keeps the text ones, and `-r` removes the JSON quotes.